**Naming rows when a mod places more than one**

A Claude Code mod that keeps several lines in the terminal transcript must give each one a separate name. The allowed characters are letters, digits, underscores and hyphens, with at least 1 and at most 64 of them, so `build-status` is valid. Claude Code doesn't supply this name; the author makes it up and passes it as the `id` in a call to `$.ui.place`, the row-placing method that requires Claude Code v2.1.314 or later.